The owner of a secondhand record shop has `claude-opus-5-5` identify vinyl pressings on collector websites through the Claude API's browser use tool. Her developer hears that Anthropic already guards against malicious pages and considers dropping the sandbox to cut hosting work.

Anthropic does supply two defenses against prompt injection, meaning page text written to manipulate the model. The model is trained to resist it, and classifiers automatically scan what the browser returns, such as page text or screenshots. The sandbox should stay anyway. On supported models, `claude-opus-5-5` included, Claude sometimes follows instructions found in a page even when they conflict with the developer's. The developer's own precautions remain important with the classifiers in place: an isolated container or virtual machine, a domain allowlist, a URL scheme check in the `navigate` handler, and human confirmation of consequential actions.